**Why an in-process teammate lacks its role's MCP servers**

An in-process teammate in a Claude Code agent team gets its MCP servers from your project and user settings, whatever its subagent definition declares. A split-pane teammate is treated differently: Claude Code does apply the servers from the definition to it, under the same rules that cover a session started with `--agent`. The field involved is `mcpServers`. Teammates are separate Claude Code instances spawned by a lead session, available once the experimental agent teams feature is switched on through `CLAUDE_CODE_EXPERIMENTAL_AGENT_TEAMS=1`.